A junior researcher at a farm-equipment maker has a transcript in which a mechanic talks about ordering parts, and she is unsure what to pull out of it. Anthropic's product-management plugin includes the synthesize-research skill, which tells Claude to identify, for each interview, what the participant described doing, experiencing or feeling. It gives three instructions for these observations.

First, distinguish behaviors (what participants do) from attitudes (what they think or feel). The mechanic phoning the dealer is a behavior; his distrust of the online catalog is an attitude. Second, note context: when, where, with whom and how often. Third, flag workarounds, which the skill calls "unmet needs in disguise." If the mechanic keeps a handwritten list of part numbers taped to his toolbox, that list is a workaround and gets flagged.